**Safety Notice arrived with `"case_ids": []`. Bug?**

It's valid. In Enterprise Frontier Safeguards (beta), a Safety Notice is a message from Anthropic, and `case_ids` lists the Safety Cases it concerns. An empty list means the notice is about your organization as a whole.

Read `kind.type` next, which is `response_requested`, `warning`, or `question`. Then read `message`, which holds the text in up to 2,000 characters and never quotes a Transcript (the copy of a prompt and response). The file also carries `schema_version`, `created_at`, `respond_by`, and an `id` that begins with `rvn_` and names the file.